**Lower the effort or change the model?**

For a retail conversation agent starting at $0.142 USD per task on Claude Opus 5 at default effort, the two options paid very differently. Dropping to `low` effort on the same model removed 17% of the cost. Moving to Claude Sonnet 5, still at `low`, brought the price to $0.055 USD, 61% under the start, with a 75.4% pass rate. Anthropic measured this on earlier models with tau2-bench retail, in the first search driven by `hillclimb` from the Claude API skill.